Confirming that a Zoom integration still works after an SDK upgrade includes trying it by hand: join a meeting, check audio and video, share a screen, record if recording is used, and exercise any custom UI features. Those manual tests come after the work is placed on its own branch, for example with `git checkout -b sdk-upgrade-v3`, the package is updated with `npm install @zoom/meetingsdk@latest`, and `npm test` has run. The sequence comes from the SDK Upgrade Guide in the partner-built Zoom plugin for Claude, in the knowledge-work-plugins GitHub repository.